**New to the Python SDK: what does a streaming call with automatic model fallback look like?**

Use `client.beta.messages.create`, since server-side fallback is a beta feature. It retries a refused request on another model in the same API call. Three arguments set it up: `fallbacks="default"`, the beta header in `betas`, and `stream=True`. The return value is something you loop over to receive events.

```python
client = anthropic.Anthropic()

stream = client.beta.messages.create(
    model="claude-opus-5-6",
    max_tokens=1024,
    fallbacks="default",
    messages=[{"role": "user", "content": "How do I prevent buffer overflows in C?"}],
    betas=["server-side-fallback-2026-07-01"],
    stream=True,
)

for event in stream:
    print(event.type)
```

This loop prints event types such as `message_start`, `content_block_delta` and `message_delta`. The model must be one that supports the feature, as `claude-opus-5-6` does, and a response can still end with the stop reason `refusal`.